Priya maintains a research assistant that her logistics company runs as a Claude Managed Agents agent on Amazon Bedrock. Each time the instructions need a tweak, she has been creating a fresh agent and repointing her scheduling code to the new ID.

She can change the existing agent instead. The Update Agent endpoint of Claude Managed Agents on Amazon Bedrock, which is in beta, is a POST request to this address:

```
POST https://bedrock.$AWS_REGION.amazonaws.com/anthropic/v1/agents/{agent_id}
```

The path parameter `agent_id` is the unique identifier of the agent being updated, such as `agent_011CZkYpogX7uDKUyvBTophP`. The changes go in the JSON body. A successful call returns a `BetaManagedAgentsBedrockAgent` object, which represents a Managed Agents `agent` on Amazon Bedrock and shows fields such as `system`, `tools`, `updated_at` and `version`.